**Q: Zoom has webhooks, WebSockets, an SDK, RTMS... I figured these are all just different pipes for the same events, so I can pick whichever is easiest. Is that so?**

No. The partner-built Zoom plugin for Claude labels "all events are the same" a misconception in its guide "Retrieve Meeting Details and Subscribe to Events". Different Zoom event systems provide different event types. Webhooks carry meeting lifecycle events, and WebSockets carry the same ones at lower latency. The Meeting SDK provides in-meeting events, while RTMS, the real-time media system, adds audio/video streams and transcripts to participant events. The guide's solution is to choose the event system that fits your use case.